A Notion database of categorized tools was the end product of an internal workflow at Clay, a sales outreach company. The input was URLs of relevant tools parsed out of Slack messages. Clay's AI research agent, Claygent, scraped information from there, and Claude sorted it into the database. Anthropic's Clay case study calls this use case market landscape categorization.